**Zero, zero, two**

Those are the entry counts from a three-turn Claude API session on `claude-opus-5-6` in which only the last request has a `system` prompt. The two entries are `thinking_dropped` with reason `prefix_binding_mismatch`, at `messages.1.content.0` and `messages.3.content.0`, the thinking from both earlier answers. A turn without thinking lowers the final count. This result depends on the `thinking-binding-controls-2026-08-01` beta header and on one setting: `"error"` would turn request three into the "bound to a different conversation" 400 error, while the run above has `prefix_mismatch_behavior` set to `"drop_block"`.